Consider a pipeline step that pulls a few named fields out of each incoming document. The developer wants those fields and no extras, run after run. A model that stays precise, thrashes less and infers no requests beyond those made is generally the better performer here, and likewise for other API use cases whose prompts were carefully tuned. That describes the more literal instruction following of Claude Opus 4.8, which generally benefits structured extraction and pipelines that need predictable behavior.